When a knitter opens a pattern, the app already has its instructions loaded. The developer wants to send that text together with the knitter's question, with no lookup step, and show which pattern the answer came from.

This is a job for `search_result` blocks placed in the user's turn, and the API for it is the Messages API. Managed Agents doesn't accept these blocks in `user.message` events, only in tool results. The content of the user message pairs the block with a `text` question:

```json
[
  {
    "type": "search_result",
    "source": "https://example.com/patterns/cable-hat",
    "title": "Cable Hat",
    "content": [{ "type": "text", "text": "Cast on 96 stitches and join in the round." }],
    "citations": { "enabled": true }
  },
  { "type": "text", "text": "How many stitches do I cast on?" }
]
```

Citations are off by default, and every search result in a request must share one setting, because mixing returns an error. Assistant messages containing search results are rejected.